**Checking that a runner received the Agent Proxy address**

After giving a Claude Code self-hosted runner the address of the self-hosted Agent Proxy (public beta), with `--agent-proxy-url` or `SELF_HOSTED_RUNNER_AGENT_PROXY_URL`, read the log that the runner writes when it starts. A runner with the address set prints a fixed sentence and then the address itself. The text to look for is:

```text
Every session on this runner goes through the agent proxy at
```